**Why denying a spend limit increase request returns 400, and why a retry is safe**

An HTTP 400 comes back from the Claude API when a client tries to deny a spend limit increase request that is already `approved`. Repeating a denial is a different case. If a script loses the response and resends the call for a request that is now `denied`, the repeat is idempotent and the outcome stays the same. Both rules belong to Deny Spend Limit Increase Request, the POST endpoint at `/v1/organizations/spend_limit_increase_requests/{spend_limit_increase_request_id}/deny`.